**Memo to a new administrator: what an Activity Feed key also opens**

You will be issuing Compliance Access Keys for our organization, which has Access Transparency enabled, so you should know how those keys relate to the transparency log. The log is a beta feature: a signed, append-only record that Anthropic maintains of our Access Transparency events.

You will not find a log-specific permission to grant or withhold. The credential is the one used for the Activity Feed, a Compliance Access Key scoped to `read:compliance_activities`. Callers put it in the `x-api-key` header, add the `anthropic-version` header, and need the Compliance API enabled for the organization. Any key that can read our feed, whether it belongs to our organization or to our parent organization, can therefore read the full log, down to the event fields inside entry bundles.

Such a key grants reading only. Everything sits under `https://api.anthropic.com/v1/compliance/transparency_log/`, and the six routes are `GET /checkpoint`, `GET /keys`, `GET /inclusion`, `GET /consistency`, `GET /tile/{level}/{index}` and `GET /tile/entries/{index}`. Nobody on our side can edit or remove an entry through them.

Anthropic does not delete entries either, and the log carries no expiry date. It is kept if we stop using Access Transparency and after the organization is deleted, because detecting removed entries is the purpose of the log. The practical consequence concerns retention. Events on the Activity Feed are retained for 6 years, while each event's leaf fields, the ones held in entry bundles, remain for as long as the log remains.